Field technicians for a solar-panel installer photograph each rooftop junction box, then type a description of what they see so that the company's Claude Opus 5.6 assistant can comment on it. The typing step can go. With vision in the Claude Messages API, one request holds images as well as text, and Claude reads both.

The photo becomes a block with `"type": "image"` inside the `content` array of a `user` message. The technician's question travels as a `text` block in that same array. In Python:

```python
import anthropic

message = anthropic.Anthropic().messages.create(
    model="claude-opus-5-6",
    max_tokens=1024,
    messages=[{
        "role": "user",
        "content": [
            {"type": "image", "source": {"type": "url", "url": photo_url}},
            {"type": "text", "text": "Which cables look loose?"},
        ],
    }],
)
```

Here `photo_url` is the photo's web address. The image's `source` can instead be of type `base64`, which carries the encoded picture itself.